**What users run while an update is pending**

Members of a Claude Team or Enterprise organization keep working with the same approved release of a library skill or plugin even after its author has submitted an update. The switch is automatic and covers every person using the item, but it happens only once a reviewer acts. The event that triggers the rollout is approval of the new version.